**Q: My cleanup job archives child threads and gets a 400 with `workflow_run_open`. Fix?**

Skip threads that belong to a workflow run. In Claude Managed Agents dynamic workflows (beta), you don't need to archive them, because the server archives each one no later than the end of its run.

While the run is open, you can't archive its threads. The request returns a 400 with `error.details.error_code: "workflow_run_open"`, unless the server has already archived that thread.

To filter them out, look at each thread's `workflow_run_id`. A run's threads carry the run's ID there, and every other thread has `null`, so limit the cleanup job to threads where the field is `null`.